Connector permissions are the part of a Claude Enterprise custom role that controls which connectors, and which tools on them, the role can use. Connectors are the apps and services connected to the organization, such as Slack, Google Drive, or Jira, while capabilities cover Claude's built-in features. You set connector permissions on the Connectors tab of the role editor, next to the Capabilities and Permissions tabs. They apply only to members whose role is set to "Custom."